At a ski resort, a TypeScript admin panel and a Java booking engine both ask Claude to write snow-report blurbs. Neither sets a region in code, and the shared server keeps its region in the AWS config file. The panel works, while the booking engine finds no region.

The beta Claude Platform on AWS SDKs differ here. When no region option is passed, TypeScript and Rust try `AWS_REGION`, then `AWS_DEFAULT_REGION`, and then check the AWS config file, which explains the panel's success. Java reads the environment only when `AwsBackend.fromEnv()` is called. That call uses the default AWS Region provider chain, which also checks the AWS config file and EC2 instance metadata.

The booking engine can therefore call `AwsBackend.fromEnv()` to pick up the server's configured region, or it can set the region directly with `.region()`.